**Q: I've always run MCP servers locally. What's the actual case for hosting one remotely?**

Anthropic's `build-mcp-server` skill, in the mcp-server-dev plugin, gives four reasons for making a remote streamable-HTTP Model Context Protocol (MCP) server its default. First, there is zero install friction, since users add a URL and are done. Second, one deployment serves all users, and you control upgrades. Third, OAuth flows work properly, because the server can handle redirects, the DCR auth flow and token storage. Fourth, it works across Claude desktop, Claude Code, Claude.ai and third-party MCP hosts. The skill's stated exception is a server that must touch the user's local machine.